`anthropic-beta: efs-2026-10-01` is the beta header for customer-owned storage in Enterprise Frontier Safeguards (EFS), the beta feature that places a workspace's Sealed Safety Data in a bucket you own. When you call the Admin API with cURL for the Amazon S3 setup, include it on each request, paired with the version header and a bearer credential. The credential is a short-lived `org:admin` access token from an account with the admin role.

```
anthropic-version: 2026-10-21
anthropic-beta: efs-2026-10-01
authorization: Bearer $ANTHROPIC_AUTH_TOKEN
```